A maintainer regrets the name she gave a resource type and wants to change it without stranding people who already created resources with it.

REVIEW.md in anthropics/terraform-provider-anthropic allows this as a break that comes with a state migration. A resource type may be renamed, or one of its attributes may change type, shape or name, when the same pull request migrates existing state, the values Terraform recorded under the old provider. A resource created under the base (the branch treated as released) must still plan, apply and destroy under the head (the pull request's version).

The mechanism depends on the change. A changed attribute needs a schema `Version` bump and a `StateUpgrader`. A renamed resource type, her case, needs `MoveState`. Had she wanted to change a data source or the provider block, this case would never cover it, because those have no state to migrate.